**Q: I set `--load-duration 30` in the MCP Inspector and `elapsedMs` came out above 30000. I thought the duration was a hard cutoff.**

The duration only stops new calls from starting. Calls already in flight are allowed to finish, so `elapsedMs` can exceed the window by up to one call; a 30-second load test might report 30012.4. The overrun is limited, because each call is still bounded by the server's request timeout, set as `requestTimeout` in the catalog or config file.

The window also acts as a floor. A run that reaches its `--load-duration` is measured over at least that whole window, so a `--load-rate 1` run over five seconds reports 1 call per second.